A product manager at a travel startup asks, "Who or what is supposed to judge whether our itinerary prompt is any good?" One engineer wants a script, another wants a second AI call, and the manager offers to read everything herself.

All three proposals match the main approaches to grading outputs in prompt evaluation, as laid out in Claude Academy's course on Claude with Google Cloud's Vertex AI:

- **Code graders** evaluate outputs programmatically using custom code.
- **Model graders** use another AI model to assess quality.
- **Human graders** are people who manually review and score outputs.

Model graders and human graders can also compare two versions of an output. If the team wants to set two candidate itineraries side by side, the second AI call or the manager's own review can do that job.